## Hosted browsers with the browser toolset

A hosted browser changes who controls two safeguards of the Anthropic TypeScript SDK's beta browser toolset (`browser_toolset_20260801`). Egress rules and isolation are the provider's, so a request that the driver's interception misses can reach whatever the provider's network can. A hosted browser also cannot mount your upload roots, the directories that uploads may come from. Either refuse path uploads and use the `document_ids` input of `file_upload`, or check paths where the browser runs.